If a Common Room workspace has no Opportunity object, Salesforce opportunities aren't mapped there and attribution work ends at that point. Where the object exists, its `cot_…` id (the `objectTypeId`) is needed, together with the ids of the Account and of any "Opportunity Contact Role" junction, while Event/Task objects may stand for meetings. The roi-attribution skill in the Common Room plugin has Claude pull just these ids out of the large response from `commonroom_get_catalog`.